`/validate-data`, the review command in Anthropic's Data Analyst plugin, takes one argument, the analysis to review:

```
/validate-data <analysis to review>
```

That analysis may come in five forms. It can be a document or report already in the conversation, a file (markdown, notebook or spreadsheet), SQL queries together with their results, charts with their underlying data, or a description of the methodology and findings.